**Measuring model latency on the Claude API when timings are noisy**

A latency reading mixes several things: the model's work, tool execution, the network and how busy the service is. The Claude Cookbook's latency guide of November 2, 2026 uses a different control for each unwanted contribution.

Backends and networks are held constant. In its eval of 154 insurance tasks, the tools are simulated and each call is assigned the same fixed network time, which leaves the model as the thing being timed. The price of this isolation is that a real deployment will see extra delay from its own services and network, which these numbers omit.

Nondeterministic variance is reduced by repetition, with the full task set run three times. Even so, the rounds disagree. For Claude Opus 5.5 at medium effort, the p90 of time to last token (TTLT, the wait for a complete response) came out at 10.6s, 11.2s and 12.2s, a 1.6-second spread with nothing changed. A difference between two configurations is therefore called significant only when a bootstrap test puts it at p < 0.05.

The narrower question of how much time prompt length adds gets a narrower experiment. The request sets `max_tokens=1`, so the elapsed seconds consist of reading the prompt plus a fixed overhead. Caching is off, and a tag built from `time.time_ns()` makes each prompt one that nobody has sent before. Every prompt size is run three times, and here the fastest run is kept, which leaves out moments when the service was busy.